`recordings_list` and `get_recording_resource` are two Zoom MCP tools for recordings, and each needs its own OAuth scope. According to the Zoom plugin's OAuth guide, `recordings_list` needs `cloud_recording:read:list_user_recordings`, which Zoom labels as listing all cloud recordings for a user. `get_recording_resource` needs `cloud_recording:read:content`, the scope for reading recording content.